`GoogleCloud` inside an SDK client's name, written `googlecloud` in Go, marks code that targets Claude Models on Google Cloud (Anthropic managed). `Vertex` in the name, or `vertex` in Go, marks code for Claude on Vertex AI, which Google operates. IAM roles give a second signal. The Anthropic managed offering uses `roles/claude.admin`, `roles/claude.user` and `roles/claude.viewer`, whereas Vertex AI relies on Google's own roles for that product.